# Worked example: a phone app and a lobby kiosk

Suppose a team plans two Zoom clients, one for phones and one for a lobby kiosk that has no browser. The team consults `zoom-oauth`, the authentication reference skill in the partner-built Zoom plugin from Anthropic's knowledge-work-plugins repository.

**The phone app.** In the skill's terms, a mobile app is a public client, one that cannot keep secrets, and a single-page app (SPA) falls into the same category. Public clients require PKCE, short for Proof Key for Code Exchange (RFC 7636). The team reads `concepts/pkce.md` for the reasoning, takes the complete code from `examples/pkce-implementation.md`, and then reads `concepts/state-parameter.md`, because the OAuth `state` parameter is what protects against CSRF.

**The kiosk.** Devices that lack browsers, with TVs and kiosks as the skill's examples, use the device authorization flow. Its grant type is `urn:ietf:params:oauth:grant-type:device_code`, and it is implemented by polling. The reading order is the device part of `concepts/oauth-flows.md`, then `examples/device-flow.md`, then `troubleshooting/common-errors.md` for device-specific errors.

**Background for both.** By this point the team has opened three of the five files in `concepts/`: PKCE security for public clients, CSRF protection with `state`, and the flows document, which describes the S2S (Server-to-Server), User, Device and Chatbot flows. Two remain. `token-lifecycle.md` explains how tokens expire, refresh and get revoked, which matters for the kiosk because its token lasts 1 hour and is renewed with a refresh token that expires after 90 days. `scopes-architecture.md` sets Classic scopes against Granular ones.